Curious about every option, a product manager on the Claude Pro plan opens the advanced part of the dialog while adding her team's remote MCP (Model Context Protocol) server. She finds a setting for how Claude talks to the server and wonders whether switching it would help.

That setting is **Advanced > Transport** in Claude's **Add custom connector** dialog, where the dialog has it. She should change it only if the server's documentation says to.

The URL itself can also decide the transport. A server URL ending in `/sse` selects the older SSE transport. So an address such as

```
https://mcp.example.com/sse
```

uses SSE. Whatever she enters should be the HTTPS address where the server accepts MCP requests, for example `https://mcp.example.com/mcp`, taken from what the server's maintainers provide.